A tool-use `CreateMessageResult` is the reply an MCP client returns for `sampling/createMessage` when the model wants to call tools. Its `stopReason` is `"toolUse"`, and its `content` array can hold several `tool_use` blocks, each with an `id`, `name` and `input` in the example below. Model Context Protocol version 2026-07-28 deprecates this result type.

```json
{
  "role": "assistant",
  "content": [
    {"type": "tool_use", "id": "call_abc123", "name": "get_weather", "input": {"city": "Paris"}},
    {"type": "tool_use", "id": "call_def456", "name": "get_weather", "input": {"city": "London"}}
  ],
  "model": "claude-3-sonnet-20240307",
  "stopReason": "toolUse"
}
```